A new workspace on the Claude API, Claude Platform on AWS, or Claude Models on Google Cloud (Anthropic managed) doesn't copy the settings of other workspaces. When you create one to separate zero data retention (ZDR) traffic, check its spend and rate limits before you use it. Check its data residency settings too if you use US-only inference. If you signed ZDR terms outside the Verification Portal, ask your Anthropic account team before you send traffic through the new workspace.